**Which cursor mistakes produce a 400 on local session messages?**

*I'm writing error handling for the Claude Compliance API and want to cover each cursor case.*

There are two on `GET /v1/compliance/apps/sessions/local/{session_id}/messages`, the Claude Enterprise endpoint for transcripts of sessions on users' machines. The cursor is the `next_page` value that you send back as `page`.

- **Invalid cursor:** it was issued for another session, or under another `order` value.
- **Expired cursor:** 24 hours have passed since the first page of that walk. The error tells you to restart without `page`.

For the expired case, drop `page` and begin again. The new walk reflects the current retention boundary, so calls that aged out in the meantime are no longer part of what you read.